**Lifetime of a code execution container**

Containers of the Claude API code execution tool, the sandboxes where Claude runs Bash commands and edits files, last 30 days. The count begins at creation. After the limit passes, the container is expired and the API will not restore it: any request whose top-level `container` parameter points to it receives an error. Recovery takes one step. Send the same request again with `container` omitted, and the API provides a new container.